From memory, a developer at a car rental company typed "depot" as the label name for Claude projects, although the admin who set things up had named it "depot-code". The request was rejected with status `400` and this message:

```
tags: every key must name a tag key defined in claude.ai's settings
```

In project tags, a beta feature of the Admin API, each name in the `tags` field must be one of the organization's tag keys. Any other name produces an `invalid_request_error` whose `error.details.error_code` is `unknown_tag_key`. The remedy is to list the tag keys and copy the `key` exactly, "depot-code" in this case. The error doesn't say which name failed. With several tags in the request, sending them one at a time finds it, but each accepted request takes effect, so the project can end up with only some of the tags.